**Where the `^10.2.0` range in the Vertex package came from**

A developer who inspects the dependencies of Anthropic's TypeScript package for Google Vertex may find the version range `^10.2.0` on its Google authentication library. That range was set on 2026-06-30, when version 0.19.0 of the Anthropic TypeScript Vertex SDK bumped the library. The dependency's package name is `google-auth-library`.